**Exploring an MCP server without leaving the terminal**

Someone logged in to a remote machine over SSH, or working inside a locked-down environment, can still browse a Model Context Protocol (MCP) server's tools, resources, and prompts interactively. So can a developer who would rather remain at the terminal. The client for these cases is the TUI, the terminal version of the MCP Inspector, and its interactive exploration of those three server features matches the web client's.